`Chat` is a TypeScript React component in the chat example of the partner-built Zoom plugin, at `skills/video-sdk/web/examples/chat.md` in the anthropics/knowledge-work-plugins repository. It implements chat for the Zoom Video SDK for Web. The file imports `VideoClient` and `ChatPrivilege` from `@zoom/videosdk`. The component has one prop, `client`, typed as `typeof VideoClient`, and calls `client.getChatClient()` to obtain the chat client it works with.

```typescript
import { VideoClient, ChatPrivilege } from '@zoom/videosdk';

interface ChatProps {
  client: typeof VideoClient;
}

export const Chat: React.FC<ChatProps> = ({ client }) => {
  // ...
  const chatClient = client.getChatClient();
  // ...
};
```